**Worked example: two API uploads of a Claude Enterprise plugin**

A team publishes a plugin named `sales-toolkit` from its build pipeline through the Plugins API. Content scanning, the check reported in the `content_scan` field, is on for the organization.

*Upload one.* The pipeline calls `POST /v1/organizations/plugins` without naming a marketplace. The plugin lands in the library marketplace, the organization-owned `manual` marketplace that takes such uploads. Had nothing been uploaded there before, this request would create it.

The upload produces a version, and versions are immutable. Uploads made in claude.ai and Git synchronizations create new versions in the same way. The plugin tracks its versions with two pointers: `latest_version_id` identifies the newest version, and `served_version_id` identifies the one that members are served.

*Upload two.* The pipeline sends a fix to `POST /v1/organizations/plugins/{plugin_id}/versions`. The first version is unchanged, and a second one becomes the newest. Nobody has chosen a version, so `served_version_pinned` keeps its default of `false`, under which the served version normally follows the newest. Java and PHP SDK code reads this field as `servedVersionPinned`; C# and Go SDK code reads `ServedVersionPinned`.

For an unpinned organization-owned plugin with scanning on, an API upload is normally served at once. That has a cost: members can be left without the plugin while the scan runs, and also after the scan fails.

*A different route.* Suppose that a member or an administrator had published the second version into the plugin. It would be served when the publish goes through, and the plugin would be pinned to it, with `served_version_pinned` reading `true`.